WooCommerce Sales & CRO - Automations.app is a plugin listed in the Claude marketplace. It takes the URL of a Woo store, meaning a shop that runs on WooCommerce, and audits that store to find where shoppers drop off. The "CRO" in the plugin's name stands for conversion rate optimization, and the audit starts from the store's web address.